**`${CLAUDE_PLUGIN_DATA}`**

`${CLAUDE_PLUGIN_DATA}` is a path variable that gives a Claude Code plugin a directory that survives updates. It is meant for `node_modules`, virtual environments and caches. The variable resolves to `~/.claude/plugins/data/<id>/`, where `<id>` is derived from the plugin identifier, and the directory is created the first time it's referenced. It differs from `${CLAUDE_PLUGIN_ROOT}`, the install directory, whose path changes with each version.

```text
${CLAUDE_PLUGIN_DATA}/node_modules
```